A Zoom Video SDK session on Android involves two values that the app generates itself: an id for the session or topic, and a display name for the user in that session. The partner-built Zoom plugin in Anthropic's knowledge-work-plugins repository lists both as runtime variables in its Video SDK Android reference. The id, which the app's workflow produces, goes in `VIDEO_SDK_SESSION_NAME`. The display name, drawn from the app's user profile, goes in `VIDEO_SDK_USER_NAME`.